**Rescheduling a job that polls for Claude usage**

A job tuned to the legacy Usage and Cost API could expect usage figures roughly 30 minutes after the traffic, and cost figures once a day. That timing is too tight for the beta Usage and Cost Analytics API, where the typical wait is up to 4 hours and the delay can reach 24. To judge what a response covers, read the timestamp that each one carries: later usage is absent or incomplete, and some earlier usage might be as well. The field is `data_refreshed_at`.